Hand-built `Map` objects hold the conversation history of a parcel-locker help bot: one shape for plain text, one for a lookup that Claude requested, one for the lookup's answer. The maps are fragile, and the Java team wants real classes for these message pieces.

The Claude API Java SDK supplies them as content block parameter types, meaning the classes for the pieces of content placed in a request. All four are in the non-beta package `com.anthropic.models.messages`.

```java
import com.anthropic.models.messages.ContentBlockParam;
import com.anthropic.models.messages.TextBlockParam;
import com.anthropic.models.messages.ToolUseBlockParam;
import com.anthropic.models.messages.ToolResultBlockParam;
```

The names line up with the bot's three map shapes: text, tool use and tool result. Because the package is the non-beta one, these types accompany calls through `client.messages()` and the `MessageCreateParams` from the same package. Calls through `client.beta().messages()` use `com.anthropic.models.beta.messages.*`.